**I've kept books for years. I assumed the NumbersGame plugin for Claude only categorizes bank transactions. Is that all it does?**

No, coding the bank feed is only one of five jobs that the NumbersGame listing in the Claude plugin marketplace names. According to that listing, the plugin handles QuickBooks Online and Xero bookkeeping across "month-end close, book reviews, bank feed coding, reconciliations and client reports." Bank feed coding is the transaction categorizing you had in mind. Beyond it, the listing says NumbersGame covers closing the books at the end of the month, reviewing the books, reconciling accounts and producing reports for clients.